# Why a Claude prompt cache trails the conversation by one response

In Claude API prompt caching, a request stores its own content and not the answer it produces. A response can reach the cache only later, when the application sends it back as part of a new request. Tool use with thinking shows the effect clearly.

Suppose a user asks about the weather in Paris, and the first response holds `thinking_block_1` and a `tool_use` block. The second request repeats the user message and those two blocks, then adds `tool_result_1` with a cache breakpoint. Its cache entry covers four items: the user message, `thinking_block_1`, the `tool_use` block and `tool_result_1`. The new thinking and text generated in reply are not part of it.

This is also the route by which thinking blocks get cached. They cannot carry a `cache_control` marker of their own, yet they are stored with the rest of the request content when a later call supplies tool results and passes the thinking back. The behavior occurs even when no explicit `cache_control` marker is present.

As long as each user message consists of tool results alone, the cache stays valid. The outcome starts to depend on the model when the user turn contains something else, such as typed text:

- **Cache stays valid:** Claude Opus 4.5 and later Opus models, Claude Sonnet 4.6 and later Sonnet models, Claude Haiku 5.5, and every Claude Fable and Claude Mythos model preserve thinking blocks by default, so earlier thinking remains in the cached prefix.
- **Cache is invalidated:** every other model removes all previous thinking blocks from context at that point.